Asked what may be edited in his wine-pairing chatbot, a shop owner shrugs and allows everything that raises the score. A moment later he remembers that the bot's dry, understated voice is what regulars like about it, and that the eval does not score voice.

The `/claude-api hillclimb` workflow, which tunes a Claude app against an eval, accepts an open scope such as "whatever moves it". It still asks separately what is off-limits, because there is almost always something. Typical items are a compliance disclaimer, a tone requirement, or a tool that is contractually required.

The owner names the prompt paragraph that sets the voice. Once recorded, the off-limits list is a hard constraint for every round, so that paragraph is left alone even if rewriting it seems likely to improve the score.